**Onboarding note: your first image request to the Claude API (TypeScript SDK)**

Welcome to the team. Before you touch the alt-text service, here is how a picture reaches Claude from TypeScript.

You keep using `client.messages.create`, the same call that sends plain text. What changes is the user message. A text-only question can set `content` to a string. A question about a picture sets `content` to an array of content blocks, which are small objects that each declare a `type`. Our requests put the image block first and the text block with the question after it.

Inside the `type: "image"` block, the `source` object says where the pixels come from, and `source.type` has two options:

- `"url"` gives the address of the image.
- `"base64"` carries the encoded image data inside the request.

Our pictures are already published on the web, so we use the first option. The code opens no file and encodes nothing:

```typescript
import Anthropic from "@anthropic-ai/sdk";

const client = new Anthropic();

const response = await client.messages.create({
  model: "claude-opus-5-6",
  max_tokens: 16000,
  messages: [
    {
      role: "user",
      content: [
        {
          type: "image",
          source: { type: "url", url: "https://example.com/image.png" },
        },
        { type: "text", text: "Describe this image" },
      ],
    },
  ],
});
```

Both blocks sit in one message with `role: "user"`, so the picture and the instruction arrive together. If you later handle a file that exists only on your machine, the array keeps this shape and only the `source` object switches to the `"base64"` form.